**Q: Should my app resolve document names to URLs before calling the Claude API? People ask my bot about a named repository's README and never include the address.**

You can leave that lookup to Claude by enabling two tools in the Messages API request. With web search and web fetch both in `tools`, a model such as `claude-opus-5-6` handles a named page without a link by searching for it and then fetching the result. A request for the README of the anthropics/anthropic-sdk-python repository is a typical case.

```json
[
  {"type": "web_search_20250305", "name": "web_search", "max_uses": 3},
  {"type": "web_fetch_20250910", "name": "web_fetch", "max_uses": 5}
]
```

Search is needed because web fetch only retrieves URLs that already appeared in the conversation context. URLs from earlier web search results count by default, whereas URLs found only in Claude's own output do not.